A volunteer who runs the website for a community theater has a short list before opening night. She wants altered versions of cast photos, a bundle of media for the director, a backup copy of one file, and a look at how much of the group's Cloudinary account is being used.

The Cloudinary Asset Management MCP Server in the Claude marketplace includes five tools whose names fit these areas. Transforming media is the job of `transform-asset`, and `get-tx-reference` appears alongside it among the server's tools. The bundle corresponds to `generate-archive`, the backup copy to `download-asset-backup`, and the account question to `get-usage-details`. All five are among the 23 tools named on the listing, so adding this one server to Claude through its "Add to Claude" link brings them together.